**Applying precedent multiples: guidance from the initiating-coverage skill**

In Anthropic's anthropics/financial-services repository, the equity-research plugin's initiating-coverage skill carries a valuation-methodologies reference with instructions for applying precedent transaction multiples, which are multiples taken from past M&A deals, to a target company. The reference tells the analyst to adjust for differences in transaction rationale. It also says to consider market conditions at the time of the transactions against current conditions. Its third instruction is to weight recent transactions more heavily than older ones when arriving at the multiple for the target.